**Adding the branch status to every prompt**

During a deploy freeze, a release manager wants Claude Code to know the current branch and the freeze date with every message she sends. Her script prints JSON with `additionalContext` as its outermost key. No error appears, yet Claude never gets the text.

She picked the right mechanism: a `UserPromptSubmit` hook, a script that fires when a prompt is submitted and before Claude processes it, can inject text into Claude's context. The placement is the problem. Claude Code silently ignores `additionalContext` at the top level of the JSON, so it must be nested inside `hookSpecificOutput`. The script should exit 0 and print this to stdout:

```json
{
  "hookSpecificOutput": {
    "hookEventName": "UserPromptSubmit",
    "additionalContext": "Current branch: release-42. Deploy freeze until Friday."
  }
}
```

With the field nested this way, the branch state is added to every prompt.